An auction house writes lot descriptions from PHP with non-streaming Claude calls and backup models for declined requests. Its report counts model switches by looking for a marker in each response, and the totals seem too low.

The marker is the `fallback` block, which records a handover between models. PHP's `RefusalFallbackMiddleware` (client-side refusal fallback, beta) adds one only for a retry that carried a credit token, the token a refusal can include. For such a retry it also fills `usage.iterations`. A retry with no token leaves no block, so the `onFallback` option, called before each retry, is the more complete counter.

Errors follow a related rule. PHP raises a non-streaming retry's error, but after a 400 error it first resends once, without the token, a retry that had one.